Asking for a market comparison, competitor research or a competitive analysis is enough to trigger one of the skills in Anthropic's Marketing plugin, with no command required. A user who prefers an explicit command can run `/competitive-brief` instead, and its argument hint, "<competitor or market segment>", indicates that a competitor or a market segment follows. Either route leads to the competitive-brief skill.